**Retrieving a skill with an `api-key` header**

A skill lookup that sends its key in a header called `api-key`, with no `Bearer` prefix, is addressed to a host under `services.ai.azure.com`. The variable `ANTHROPIC_FOUNDRY_RESOURCE` fills in the resource name at the start of the host, and `SKILL_ID` identifies the skill:

```bash
curl https://$ANTHROPIC_FOUNDRY_RESOURCE.services.ai.azure.com/anthropic/v1/skills/$SKILL_ID \
    -H 'anthropic-version: 2026-10-21' \
    -H "api-key: $ANTHROPIC_FOUNDRY_API_KEY"
```

This is how Claude's Get Skill operation is called on Microsoft Foundry.